MCP tunnels on Claude Platform are a research preview feature. A tunnel carries requests from Anthropic to an upstream MCP server through a proxy that you run. To try the feature, a developer first has to request access, using the form at https://claude.com/form/mcp-tunnels. Claude Enterprise has its own documentation for the feature, titled "MCP tunnels in Claude Enterprise."